Staging traffic for a car-rental chatbot never shows up in the monitoring dashboard, though production traffic does. The two environments run in separate Claude Console workspaces, and the developer suspects the staging code.

The code isn't the first thing to check. The Claude API exports a workspace's OpenTelemetry spans only when a destination covers that workspace and is enabled. A destination tells the API which OTLP endpoint to send to and how to authenticate. With the developer role, she can view the destinations and see whether staging is covered. An admin then opens the destination from the OpenTelemetry settings page, changes it to cover staging, and clicks **Save**. After coverage starts, spans can take up to a minute to arrive. If some remain missing, the API also emits no span for a request whose `traceparent` header has the sampled flag off.